**v1 (sts.windows.net)** is the **Token issuer** option to pick in the Claude Console's **Connect workload** wizard when Microsoft Entra issues v1.0 tokens to your Azure workload. It takes the place of **v2.0 (login.microsoftonline.com)**. The federation issuer, which tells Anthropic who issues the tokens exchanged through Workload Identity Federation, is then registered as `https://sts.windows.net/<TENANT_ID>/`. The URL must appear exactly as it does in the token's `iss` claim.